Tomás has leaned on a terminal coding assistant every day for months to refactor services and fix tests. Lately he has been asking himself whether the same autonomy could handle work that isn't programming at all, and whether a set of tutorials he found is pitched at his level.

The tutorials are the Claude Agent SDK recipes in the `claude_agent_sdk` directory of Anthropic's claude-cookbooks repository, and Tomás is the reader they were written for. The recipes assume some level of familiarity with Claude Code. Their ideal reader has been using Claude Code for coding tasks and wants to apply its agentic power to tasks beyond software engineering; for that reader, the recipes are meant as a way to get started. A colleague who has never touched Claude Code would be missing the background that the recipes take for granted.